An in-house lawyer or HR business partner who asks "can we use a non-compete here" or "hiring in [state]", or who simply attaches an offer, is making the kind of request that Anthropic's claude-for-legal repository handles with one particular skill. That skill examines the offer letter, its restrictive covenants and the jurisdiction involved. It belongs to the employment-legal plugin, is named `hiring-review`, and runs as `/hiring-review` with the argument hint `[offer letter file, or describe the hire]`.